**Continuing a Claude API chat after swapping in a summary**

Suppose an application has replaced a conversation's first messages with the summary returned by a separate, on-demand compaction request. The turns that follow carry that summary in their `messages`, and they have a requirement of their own: each must be sent with the same beta that produced the summary, `compact-2026-09-04`. In the Python below, `held` is the number of messages the summary covers and `shared` holds the other request settings.

```python
history[:held] = [{"role": "assistant", "content": summary.content}]
history.append({"role": "user", "content": next_question})
reply = client.beta.messages.create(
    **shared, messages=history, betas=["compact-2026-09-04"]
)
```